Can a Messages API user talk to a Model Context Protocol (MCP) server without first writing an MCP client? Yes. The Claude API includes a feature, currently available in beta, that makes the connection directly from the Messages API. It supports features such as tool calling, and it lets MCP-compatible tools and services be integrated through the Claude API. This feature is the MCP connector.